**Worked example: a managed Claude Code machine that uses only Amazon Bedrock**

An administrator wants sessions limited to Amazon Bedrock and wants AWS logins refreshed through SSO. The managed settings file reads:

```json
{
  "allowedProviders": ["bedrock"],
  "awsAuthRefresh": "aws sso login --profile myprofile"
}
```

`allowedProviders` is managed-only and needs Claude Code v2.1.285 or later. `awsAuthRefresh` holds a shell command line and could sit in any settings file. Left unset, which is the default, Claude Code doesn't refresh AWS credentials for you. It was chosen here because this refresh flow writes to the `.aws` directory. A flow that prints credentials would use `awsCredentialExport` instead.

**Credentials expire.** Claude Code first checks the current credentials against STS. Only when that check fails does it run the command, and then it reads the refreshed `.aws` directory.

**Three terminals fail together.** They share the same command and credentials, so one process runs the login and the other two wait. A process that has waited 60 seconds with a request pending runs the command itself. `CLAUDE_CODE_DISABLE_AUTH_REFRESH_LOCK` set to `1` switches the waiting off.

**A developer redirects the endpoint.** Suppose `AWS_ENDPOINT_URL_BEDROCK_RUNTIME` points outside Bedrock's own service. The session remains under `"bedrock"` rather than `"customEndpoint"`, but it needs a pin: the same value set in a managed `env` block. `AWS_ENDPOINT_URL` and `AWS_ENDPOINT_URL_BEDROCK` follow the same rule.

**A developer sets `HTTPS_PROXY`.** The provider list has no say over this. It doesn't judge the network path, including certificate settings, or a cloud provider's credential and tenancy variables.